**Where does the SDK save `BetaFallbackState`? Some file, or Anthropic's side?**

*Python, new to the refusal fallback middleware.*

Neither. In the Claude SDKs' client-side refusal fallback middleware (beta), the state lives in memory only. It holds the position of the fallback list entry that took over after a refusal. To carry it into another process, save that index yourself and assign it to a fresh state:

```python
saved = state.index          # write this to your own storage

restored = BetaFallbackState()
restored.index = saved
```

Then make your requests inside `with restored:`. Remember that the index is a position in the list rather than a model name. If the restored state is used with a shorter fallback list, it raises an error, so keep that in mind when you remove entries.